Build Once AI Pages is a plugin listed in the Claude marketplace, and its job is to publish and host web pages from an AI. Its listing says that a single step puts an HTML page or a small static site online at its own address, ready to share. The listing names those two kinds of content, one HTML page or a small static site, as what the plugin publishes.